A Microsoft Purview sensitivity label is only text stored in a file, and anyone able to edit the file can change or remove it. That sets the limit of a label rule on an AI security server in Inference hooks for Claude Enterprise, where file checks are in beta: the rule catches mistakes, but not a member who sets out to get around it. A file shouldn't be allowed only because no label was found. The rule should also be tested with files the organization labeled before anyone relies on it.